**Q: I get what the contract and NDA skills do in Anthropic's Legal Productivity Plugin. What about `canned-responses`, `legal-risk-assessment` and `meeting-briefing`?**

Those three of the plugin's six skills handle templated replies, risk grading and meeting preparation. `canned-responses` covers template management, response categories and escalation triggers. For grading risk, `legal-risk-assessment` provides a risk severity framework, classification levels and escalation criteria. `meeting-briefing` covers meeting prep methodology, context gathering and action item tracking. Escalation therefore appears in two of them: as triggers in `canned-responses` and as criteria in `legal-risk-assessment`. The remaining skills in the plugin are `contract-review`, `nda-triage` and `compliance`.